The source-management skill in Anthropic's Enterprise Search plugin covers two cases of missing connections. When a user searches with few or no sources connected, Claude is told to list what is connected and suggest adding more in MCP settings, because more sources give more complete results. When a user asks about a specific unconnected tool, Claude is to give three steps: open MCP settings, add that tool's MCP server configuration, and authenticate when prompted. Future searches then include the tool automatically.